**A member has three custom roles and only one has scanning on. Are their uploads scanned?**

*I assumed every role a person holds in Claude Enterprise needs the scanning capability, or else their skills slip through. Is that right?*

That assumption is too strict. One role with the **Skill and plugin security scanning** capability is enough, so this member's own skill and plugin uploads and edits are scanned even though their other two roles lack it.

The gap appears when none of a person's custom roles has the capability. Whatever that member uploads or edits for themselves then skips the scan, and sharing doesn't change that: it stays unscanned for the member and for anyone they share it with.